For half a term, Tobias has pasted his economics problem sets into an AI tool and copied down the finished answers. His homework looks fine, but in the practice exam he couldn't solve the same problems alone.

The AI Fluency Framework, taught in Claude Academy's AI Fluency for Students course, has names for the two ways he could be working. Automation means having AI do the work for you, which is what Tobias has been doing. Augmentation means working with AI so that it adds to your work. The framework emphasizes augmentation and holds that it is more valuable than automation in a learning context. For Tobias, that means doing the problem sets himself with AI as a collaborator that adds to his effort, and no longer handing the whole assignment over.